Token counts for a Claude API call are in the `usage` object, as `input_tokens` and `output_tokens`. The reply sits in `content`, the model name in `model`, and an identifier such as `msg_013mHbppMPd2PrVJzGMZPt2D` in `id`. Three fields concern stopping: in one sample call to `claude-opus-5-6`, `stop_reason` was `"end_turn"` while `stop_sequence` and `stop_details` were `null`. Together with `"type": "message"` and `"role": "assistant"`, these fields make up the JSON object that the Messages API returns.